Students on a programming course site ask a tutor bot to check their work. The grading suite takes minutes, while fetching an assignment's description is instant. The developer wants fast lookups to flow while grading proceeds.

Async tools on the Claude Messages API fit, and Anthropic's example Python loop for them shows the pattern. When Claude calls the slow tool, `run_tests`, the loop starts the tests and answers right away with a running result:

```json
{
  "type": "tool_result",
  "tool_use_id": "toolu_01",
  "content": "Job 12 started.",
  "status": "running"
}
```

When Claude calls a quick tool, the loop answers right away with a final result, even while the tests are still going. Whenever the loop answers calls, it also includes any late results that are ready in the same message. A late result is a further `tool_result` for a call that was already answered as running. Async tools need no beta header of their own.